**Q: One product team wants a chattier agent and another wants near silence. Both use Claude Opus 5. Do they need different techniques?**

The same technique serves both. Left unguided, Claude Opus 5 narrates readily during agentic work: it tends to announce what it is about to do, and its per-message output is often longer than prior models'. It benefits from explicit guidance on how to communicate with the user during a task. The quiet team should describe the cadence and shape of the few updates it wants. The chatty team should describe its richer updates and provide examples. For both, positive examples of the desired style tend to be more effective than instructions about what not to do.